**Stopping a dream before it ends**

A memory-reorganizing job in the Claude API's beta Dreams API, called a dream, can be halted before it reaches the end of its work. The stop applies to dreams in either of two statuses, `pending` and `running`. The operation that does this is Cancel a Dream, a POST request with the dream's ID in the path:

```
POST /v1/dreams/{dream_id}/cancel
```